**Q: My understanding is that Claude for Government has a firm spending ceiling rather than open-ended usage billing. Do I have that right?**

Yes. In Claude for Government, usage is purchased in fixed increments with a hard not-to-exceed cap. Anthropic presents this as billing that fits appropriations: program offices can tie AI spend to appropriated funds. They have two ways to set up seats. One is to use standard seats, and the other is to define their own seat tiers, which carry spend and model limits. Anthropic described these billing options in its July 7, 2026 announcement of Claude Code and Claude Cowork in Claude for Government Desktop.